**Briefing: sizing up a Salesforce org before a large read**

Several endpoints describe an org before any large query is run, according to the Salesforce REST API reference in the salesforce plugin of Anthropic's claude-tag-plugins repository. All paths here are relative to the versioned base, `/services/data/vXX.0/`.

**What exists.** The global describe, `GET /sobjects`, returns all sObject names, labels and flags. An sObject is an object type such as `Account` or `Opportunity`. A narrower view comes from `GET /recent`, which lists the records that the authenticated user viewed recently and has a `limit` parameter.

**How much there is.** `GET /limits/recordCount` takes comma-separated API names in its `sObjects` parameter. The counts that it returns are approximate.

```
GET /limits/recordCount?sObjects=Account,Opportunity
```

**What allowance remains.** `GET /limits` reports the org's limits with a `Max` and a `Remaining` figure for each. `DailyApiRequests`, `DataStorageMB` and `DailyBulkApiBatches` are among them.

**How the query is laid out.** A statement in SOQL, the query language of `GET /query`, opens with `SELECT` and `FROM`. The optional clauses then follow in sequence: `USING SCOPE`, `WHERE`, `WITH SECURITY_ENFORCED`, `GROUP BY` with its optional `HAVING`, `ORDER BY`, `LIMIT`, `OFFSET`, and finally `FOR {VIEW | REFERENCE | UPDATE}`. `ORDER BY` accepts `ASC` or `DESC` as well as `NULLS FIRST` or `NULLS LAST`.

**The paging caution.** `OFFSET` tops out at 2000 and should be avoided for deep paging. The query response can carry a `nextRecordsUrl`, a full path that leads to the next page when requested as is.